A manifest fix for the Claude for Office add-in can be uploaded without any error and still never reach users. One cause, noted in the `debug` command of Anthropic's claude-for-msft-365-install plugin, is an unchanged version number: M365 Admin Center drops re-uploads whose `<Version>` matches the existing one and gives no warning. Bumping the fourth segment of `<Version>` is what lets the fix take. The version currently served is listed for the add-in under Integrated apps in M365 Admin Center.